**`MCP_OAUTH_CALLBACK_PORT` and `--callback-port` for a permanent conflict**

`MCP_OAUTH_CALLBACK_PORT` and `--callback-port` set a fixed port for the local listener that Claude Code uses to receive a remote MCP server's OAuth sign-in callback. If a different program needs that port permanently, move Claude Code to another one. Register a different redirect URI with the MCP server, then set that URI's port through whichever of the two options you use. Finish by starting the sign-in again, for example from `/mcp`.